**A reminder after each tool result: the model to exclude**

Some agent loops built on the Claude API attach a one-turn reminder whenever a tool returns. The reminder may travel as trailing `text` beside the `tool_result` blocks, or as a system message using the beta `clear_at` field (`mid-conversation-system-clear-at-2026-08-21`). Changing from one delivery form to the other does not make the every-result pattern acceptable on one model in particular: when the request targets Sonnet 5.5, the harness should not follow every tool result with a reminder, whichever form it uses.